**I'm a senior engineer weighing a step into management, which is the opposite of Ryan Law's move. I assume the "Back to Individual Contributor (IC)" lecture is only for managers who want out?**

That assumption is mistaken. The guest lecture, listed on claude.com for December 17, 2026, is meant to help attendees decide whether a move between individual contributor (IC) and manager fits where they are now, "in either direction". An IC considering management is therefore covered as well as a manager considering a return to IC work. The lessons come from Ryan Law of Grab, who has switched more than once. The listing also says attendees will leave with a picture of what being a senior IC looks like in the AI era.